**Simon Data and Claude on Snowflake: what happened there?**

Simon Data is a provider of a composable customer data platform (CDP). Anthropic's Snowflake case study says it saw particularly compelling results, using Claude to uncover previously hidden patterns and relationships in its data while maintaining strict governance standards. Jason Davis, CEO and Co-Founder of Simon Data, called generative AI key to easily extracting unknown or untapped value from customer data in Snowflake. He added: "Gaining access to Anthropic's industry-leading Claude 3.5 models within Snowflake Cortex AI empowers us to more quickly unlock value for our shared clients in a way that is secure and governed."